A suspiciously round amount in a journal entry may not come from an actual calculation, so it is worth a check as a possible round-number estimate. Foreign currency entries carry their own risk: using the wrong exchange rate or date is an incorrect FX (foreign exchange) rate error. Both appear among the 12 common errors listed by `journal-entry-prep`, a skill in the finance plugin of Anthropic's knowledge-work-plugins GitHub repository.